**Q: Same Messages API shape on Bedrock, so the rest of the Claude API comes along too? I need the Admin API and image URLs.**

The shared request shape does not bring every feature with it. Claude in Amazon Bedrock exposes the Messages API on `bedrock-mantle`, and both things you named are unavailable on that endpoint.

Five API endpoints are missing: Admin, Compliance, Usage and Cost, Models, and Message Batches. Two input sources are missing as well: URL sources for images and documents, and the Files API. A request therefore cannot point Claude at an image or document by web address or through the Files API. These restrictions cover `bedrock-mantle` and do not describe Claude Managed Agents, which uses its own endpoint on Amazon Bedrock.